`claude doctor`, run from your terminal, lets you confirm which `ripgrep` Claude Code is using for search. After installing a system `ripgrep` and setting `USE_BUILTIN_RIPGREP` to `0`, run:

```bash
claude doctor
```

Look at the Search line in the output. The switch took effect if that line shows the path of your system ripgrep rather than `OK (bundled)`.